**`command -v claude` and `Get-Command claude`: inspecting the Claude Code binary**

These commands let you confirm that the Claude Code binary exists and is executable. On macOS or Linux:

```bash
ls -la "$(command -v claude)"
```

In Windows PowerShell:

```powershell
Get-Command claude | Select-Object Source
```

Follow up with `claude --version` to confirm the binary can execute. The checks are meant for the case where a version prints but `claude` crashes or hangs on startup. All of them assume `claude` is on your PATH, so a command not found error from `claude --version` means PATH needs fixing first.